**Q: I've built with Claude's computer use before, and it was one action for each model call. Is it still limited that way?**

Not with the updated tool. Computer use lets an agent click, type, and scroll in software based on a screenshot. The updated computer use tool, released when computer use became generally available on the Claude Platform, lets Claude take several actions per turn instead of one per model call.

According to Anthropic, the effect is that tasks finish in fewer calls and less time. The browser use tool, which was added to computer use at the same time for agents working in web applications, uses the same multi-action turns.